**Q: Can claude-for-manufacturing recommend bidding only some lines of an RFQ, or is it all or nothing?**

It can split them. The `recommendation` field on the plugin's intake form takes `bid`, `no_bid` or, from contract version 7, `partial`, which means some lines are bid and some are not. The value is the roll-up of each line's own `line_recommendation`, and the contract states that it is never a decision.

Setting `recommendation` makes two other fields required. One is `recommendation_reasoning`, a list of strings. The other is `constraint_violations`, a list of objects in which each entry gives the constraint, the requested value, the plant capability, the source and `is_hard_disqualifier`. The form is emitted by the `customer-inquiry-intake` skill and consumed by `quote-build`.